The Create Listing for Etsy plugin in the Claude marketplace does more than build a new listing from a photo. It can also add sizes, colours and personalization to a listing, copy one of the seller's own listings, or write text for a Printify product.